An agent for a youth soccer league is defined, its field-reservation service is declared, and the login is already registered. Still, the Python developer cannot see how a new conversation learns which login to use.

On Claude Managed Agents (beta), authentication for Model Context Protocol (MCP) servers is supplied at session creation. Credentials live in vaults, collections that are registered once and referenced by ID, and the session receives a list of those IDs in `vault_ids`:

```python
session = client.beta.sessions.create(
    agent=agent.id,
    environment_id=environment.id,
    vault_ids=[vault.id],
)
```

The spelling varies by SDK: `vaultIds` in Java, `vaultIDs` in PHP, `VaultIds` in C# and `VaultIDs` in Go. Each session can thus authenticate with its own credentials while sharing one agent definition. The vault must contain a credential whose `mcp_server_url` refers to the same server as the declared `url`; otherwise the connection is attempted unauthenticated. Session creation does not validate the credentials.